**Which aspects of AI training clauses does the commercial-legal cold-start interview cover?**

There are seven. The cold-start interview, which sets up the commercial-legal plugin in Anthropic's claude-for-legal repository, asks for a separate playbook position on each dimension of AI/ML training rights, in this order:

1. Explicit training grants
2. Implicit grants via privacy-policy incorporation
3. Anonymization standard
4. Competitive contamination
5. Opt-out scope and durability
6. Output ownership
7. Downstream regulatory chain

The count matches the seven-point sub-checklist that the plugin's review skill runs on this clause. Each question comes with a short menu of answers. For explicit training grants, for example, the choices are hard no, acceptable if narrowly defined, or don't care.